Block had vast data resources and needed to open them to employees regardless of technical background. Its approach, as told in Anthropic's Block case study, was to pair large language models and its own internally built technology with a platform it already knew well. That platform was Databricks, which Block had long relied on as its main data engineering system, using its Spark capabilities for data processing.